# Flashcards: HIPAA readiness on the Claude API

HIPAA readiness is Anthropic's arrangement for organizations that handle protected health information (PHI) on the Claude API. ZDR means zero data retention, in both its Legacy form and its Enterprise Frontier Safeguards (EFS) form, which is in beta.

**Front:** Who enables HIPAA readiness, and where?
**Back:** An admin of an eligible organization reviews and executes Anthropic's standard BAA in the Claude Console, on the Data privacy page at `platform.claude.com/data-controls/privacy`. Anyone who cannot open the page or find the option asks an organization admin. A negotiated BAA goes through the Anthropic sales team.

**Front:** Which tools for running commands, editing text and storing memory are covered?
**Back:** The client-side `bash`, `text_editor` and `memory` tools are all HIPAA eligible and ZDR eligible. The first two run in your environment, and `memory` uses client-side storage whose retention you control.

**Front:** Does the 1M token context window fall inside the arrangement?
**Back:** Yes. On `/v1/messages` it is eligible for HIPAA readiness and for both forms of ZDR. Fine-grained tool streaming has the same ratings.

**Front:** May a HIPAA-enabled organization call `/v1/user_profiles`?
**Back:** It may, but the user profiles API is not a HIPAA-eligible service, and the profile data must not include PHI. Profiles hold metadata about end customers, with no prompts or outputs. They are not ZDR eligible and are retained under standard policy until you delete the profile.

**Front:** What happens to a flagged conversation?
**Back:** When Anthropic's automated trust and safety systems flag a chat or session, its inputs and outputs may be retained for up to 2 years, even under HIPAA or ZDR arrangements. Anthropic may also retain data where the law requires it.